Her sister's wedding guests are all staying at one Accor hotel, and a nurse who has finally had her leave approved wants a room in the same building. She has no use for suggestions or alternatives. She knows the property and her dates, and needs to learn whether anything is left.

ALL Accor, a plugin in the Claude marketplace for searching and booking Accor hotels, handles this kind of lookup. Its listing puts it briefly: "Looking for a specific hotel? Just name it. See which rooms are available for your dates." The nurse would give the hotel's name and the nights she needs, and see which rooms are available for them. The plugin's tools include one called `search_hotel_by_name`, and the listing says that booking takes place on ALL.com.